On Monday, a museum's exhibit-guide agents all answered normally after a weekend move of the self-hosted Claude Managed Agents server from `anthropic` to `bedrock`. The developer opened each agent's definition, found it unchanged, and was about to close the ticket.

An unchanged definition proves little after a change of inference provider, because three things can shift with no error:

- **Web tools:** if the new provider lacks `web_search` or `web_fetch`, agents run without the tool while the definition goes on listing it. `bedrock` lacks both.
- **Region:** an agent that pinned `inference_geo` keeps running and still shows its region, but off `anthropic` the server ignores it.
- **Speed:** an agent with `speed` set to `"fast"` drops to standard speed once the server stops accepting fast mode for its model. On `bedrock`, fast mode is off by default.

The developer should check all three against the new provider.